Fatima, a developer productivity specialist, tried the short example prompt for generating a Claude Code productivity report. Now she wants the full-length version, and she wants to show her manager what a finished report looks like before committing to the setup.

Both are files in the GitHub repository anthropics/claude-code-monitoring-guide. The Claude Code ROI guide there, `claude_code_roi_full.md`, calls its inline prompt a simplified example and points to two documents. `report-generation-prompt.md` holds the complete prompt with all metrics and detailed instructions. `sample-report-output.md` holds the complete generated report, with all visualizations and metrics.

Fatima can use `report-generation-prompt.md` as the template when she asks Claude to combine Claude Code telemetry with Linear data. She can hand `sample-report-output.md` to her manager as an example of the result.